**Design note: why the description carries so much weight in a Claude skill**

Custom skills extend Claude with knowledge and workflows particular to an organization or a person. They require code execution to be enabled. A skill may be a few lines of instructions or a multi-file package with executable code, and in either case Claude has to know when the skill applies.

Progressive disclosure handles this by layering the content of the skill's core file, `skill.md`. Level one is the metadata, which gives Claude just enough to recognize when the skill should be used without loading the full content. Level two is the markdown body, which Claude accesses after the metadata when it needs more detail.

The two required metadata fields have different jobs. The `name` is a human-friendly label of at most 64 characters. The `description`, limited to 1,024 characters, explains what the skill does and when to use it, and Claude uses it to determine when to invoke the skill.

```yaml
name: Brand Guidelines
description: Apply Acme Corp brand guidelines to presentations and documents, including official colors, fonts, and logo usage.
```

This description names an action, the materials that it applies to, and the topics that it covers. The actual color values and font sizes can wait in the body.

The qualities of the best skills fit this layering. A skill that solves a specific, repeatable task and sticks to one workflow is easier to describe than one that tries to do everything, and a good skill defines when it should be used. Clear instructions that Claude can follow, along with examples where they help, supply the detail in the body.